A support ticket arrives at a diagramming tool: a customer who registered with her Claude account can no longer log in that way. The account has no other login method, so she is locked out of her work. She belongs to a Claude Enterprise organization.

This is a known limit of Sign in with Claude, a beta feature of Claude Platform. Some people in Claude Enterprise organizations can't sign in with Claude, and that holds even for people who signed up that way earlier. A successful first sign-up is no guarantee that later sign-ins will be possible.

The developer should give every account another way to log in, including accounts first created through Claude. With a second method in place, a customer in her position could still reach her diagrams.